**Getting alerted when a new Safety Case lands in S3**

*My instinct is to switch on bucket notifications for our Enterprise Frontier Safeguards Case bucket. Good idea?*

Anthropic doesn't recommend it. In this beta, the setup file asks you to leave the bucket's configuration alone after deployment, apart from setting `ReviewExpiryDays`. Two approaches catch new Safety Case and Safety Notice files on Amazon S3 without touching the bucket:

1. **Scheduled listing.** A recurring job lists `review-cases/` and `review-notices/` with `ListObjectsV2`, compares the results with the previous run's lists, and alerts on each new object.
2. **CloudTrail matching.** Turn on AWS CloudTrail data events for those two prefixes, then match `PutObject` and `CompleteMultipartUpload` in an Amazon EventBridge rule.

With the second, the same Safety Case file can match more than once, so read its `status`.